An IT lead at a publishing company connected Claude to Slack a while ago through the integration called Claude in Slack. A new department now asks him to get them the same thing, and he isn't sure what to install.

The answer is Claude Tag. On August 3, 2026, Claude in Slack switched over to the new Claude Tag experience, and Claude Tag became the way to integrate Claude and Slack. An organization starting fresh sets up Claude Tag, while one like his that used the earlier Claude in Slack can migrate to it. Claude Tag lets people tag @Claude into a Slack conversation to hand it work, and it is offered in beta on the Team and Enterprise plans. Setting up its access and channels requires a Primary Owner or Owner.